**My federation rule has the right service account address, I've checked it three times, yet the Claude API exchange from Cloud Run keeps failing. What usually goes wrong on the Google end?**

Look at the token itself. The most common Google Cloud-side reason for a failed Workload Identity Federation exchange is an identity token with no `email` claim. A rule that matches on `email` needs that claim to be present. Add `format=full` to the metadata server request and the token will include it:

```text
GET http://metadata.google.internal/computeMetadata/v1/instance/service-accounts/default/identity?audience=https://api.anthropic.com&format=full
Metadata-Flavor: Google
```

Decode the new token, confirm that `email` equals the address in the rule, and retry `POST /v1/oauth/token`. If it is still denied, the Claude Console's authentication history page lists the reason.